An engineering manager ran a Claude Code pilot with four developers on a small service. Now she wants to extend it to sixty people working in a repository with millions of lines, and her draft budget simply multiplies the pilot's usage by headcount.

That estimate leaves out a factor: codebase size affects Claude Code's token usage. As a codebase grows, defaults tuned for smaller projects can fill the context window with instructions and file reads unrelated to the task, which costs tokens. Her team can scope what Claude sees with per-directory CLAUDE.md files and `Read` deny rules for build output. She can also set spend limits before the wider rollout. Claude Code's guide "Manage costs effectively" explains how size affects token usage and how to set those limits.